A regex that captures a field from one Claude API reply can fail on the next, once the text contains a quotation mark, an escape or more than one line. The cause is that strings in JSON have no restricted character set. Shell code that processes cURL output from the Claude Messages API should therefore avoid `sed` and `grep` for this job and address fields by path with `jq`. Here `$response` holds the captured JSON:

```bash
echo "$response" | jq -r '.usage.output_tokens'
```